Anneke leads engineering at an online retailer, and an experimental team has its own workspace in the company's Claude organization. She wants to see what caps apply to that team, adjust one of them for a while, and undo the adjustment later.

Two of the Claude API's beta Organization endpoints handle this. List Workspace Rate Limits shows the rate limits of a workspace:

```
GET /v1/organizations/workspaces/{workspace_id}/rate_limits
```

Set Workspace Rate Limits sets or clears rate-limit overrides:

```
POST /v1/organizations/workspaces/{workspace_id}/rate_limits/{rate_limit_id}
```

Each `POST` acts on one rate-limit group in one workspace, and its path carries both a `{workspace_id}` and a `{rate_limit_id}`. Anneke starts by listing the limits, then posts an override for the group she cares about. When the experiment ends, the same endpoint clears that override. Changing a second group takes a separate call.